To learn whether a Claude API response sent an explicit `null` or left a property out entirely, Go developers using the Anthropic Go SDK compare the property's raw JSON text. An explicit null reads `"null"`, which matches `respjson.Null`. A missing property reads as the empty string, which matches `respjson.Omitted`. Present values show their JSON text, so the number 1 reads `"1"`. The method that supplies this text is `.Raw()` on the struct's `JSON` metadata. With an example `Name` property:

```go
switch res.JSON.Name.Raw() {
case respjson.Null: // "null"
case respjson.Omitted: // ""
}
```